**Context window cap on `budget_tokens`**

Under the `interleaved-thinking-2025-05-14` beta, which enables thinking after tool results on models where interleaving works, `budget_tokens` for Claude API extended thinking is limited by the size of the model's context window. A value above that size returns a 400 `invalid_request_error`:

```text
`thinking.budget_tokens` should not exceed maximum possible tokens in the context window.
```

Reduce the budget to the context window size or below.